# True or false: five beliefs about Claude's browser use tool

The browser use tool is the `browser_toolset_20260801` entry in a request's `tools` array. It gives Claude member tools, such as `navigate` and `read_page`, which your application runs in its own browser.

**"Since the browser is mine, nothing from the page reaches the API."** False. The browser session, downloads and uploaded files do stay in your environment. The screenshots, page text and tab state that you return are different: they are API request content. They follow the standard retention policy, or your zero data retention (ZDR) arrangement if you have one. The tool is ZDR eligible, with restrictions that apply to Covered Models.

**"Any Claude model or product can use it."** False. Availability is limited to select models through the Messages API. Claude Managed Agents is not supported.

**"The toolset's token overhead depends on which members are on."** True. Turning on all four optional members costs about 880 input tokens beyond the default overhead, and switching members off with the entry's `configs` field brings the count down.

**"Streaming shows a member's arguments as they are being written."** False. In a streamed response, the whole `input` for each member call comes in one complete `input_json_delta`. Whole-input streaming is the only kind the tool supports.

**"Reading page structure removes the weaknesses of computer use."** False. The computer use tool controls a desktop through screenshots and coordinates, and its general agent limitations hold for browser use as well: latency, vision accuracy and prompt-injection risk. A webpage's content is untrusted input, and the actions Claude takes on live pages can have real effects.